Guesswork has eaten an afternoon: a developer of an event-ticketing support bot keeps changing one AWS setting at a time, and her encryption key still won't attach. For a customer-managed encryption key (CMEK) on Claude Platform on AWS, two checks replace the guessing.

First, she prints the key policy and compares it with the policy on the CMEK setup page for Claude Platform on AWS:

```bash
aws kms get-key-policy \
  --region <REGION> \
  --key-id <KEY_ARN> \
  --policy-name default
```

If attaching still fails, she opens CloudTrail in the key's account and finds the denied `kms:` event. It shows the calling principal, meaning the identity that was refused. For cryptographic calls it also shows the encryption context; other calls don't carry that detail. After fixing what the event points to, she clicks **Save** again.